A systems engineer has a few free evenings a month and would like to help keep the Model Context Protocol (MCP) project's tooling running. She cannot promise fixed hours, and she has been scrolling through chat history trying to find out what needs doing.

The MCP Infrastructure Working Group tracks its tasks in GitHub issues in the relevant repositories, so those issues are where she should look. Contributors can take on tasks based on their availability, which suits her irregular schedule. The group's charter also plans a shared GitHub Project board that will track priorities, owners, status and target dates. The board is described as something to be created, with a link to be added to the charter once it exists, so she should not count on finding it yet.